**Compression and EFS policies can stop the Cowork virtual machine**

NTFS compression and Encrypting File System (EFS) policies on a Windows device can prevent Claude Desktop's virtual machine from starting, which affects Cowork (the app's agentic workspace) and Advanced file analysis in Chat. Administrators who apply such policies to a fleet running Claude Desktop for Claude for Government should exclude one path from them: `%LOCALAPPDATA%\Claude-3p`.